# Worked example: fixing a silent hook in Claude Code without restarting

Priya has a Claude Code session open and a hook that should respond to the `Edit` and `Write` tools. Running `/hooks`, the command that lists active hook configurations, shows her hook. It never fires.

A hook that is listed but inactive usually has a faulty `matcher`, the single string that names the tools it covers. She opens `settings.json` and finds this:

```json
"matcher": "Eddit,Write"
```

The comma is her first question. From v2.1.191, `,` works as a separator just as `|` does. Before v2.1.191, a comma fell through to regex evaluation, and the matcher never matched, which would explain the hook staying quiet for both tools. Her second finding is the spelling: `Eddit` is not a tool name, and a misspelled name matches nothing and fails silently. She fixes both, choosing `|` because it also works on versions older than v2.1.191:

```json
"matcher": "Edit|Write"
```

She saves and leaves the session running. Claude Code applies `settings.json` edits to a live session after a brief file-stability delay, with no restart. That holds even when the file, or the project's `.claude/` folder itself, was created after the session began. The exception is versions before v2.1.257, which didn't detect edits in a `.claude/` folder created after startup.

A few seconds later, `/hooks` still displays the old string, so she runs `/hooks` once more and the view refreshes. Had the corrected hook stayed quiet, her next step would have been to observe hook evaluation live by launching a session this way and triggering the tool call:

```bash
claude --debug
```